Whether a PDF is linked online, encoded as base64 inside the request, or uploaded earlier to the Files API and identified by `file_id`, Claude's Messages API receives it in the same wrapper. Only the `source` differs, and the choice among these three source kinds is limited by what the platform allows. The wrapper is a content block whose type is `document`. In the Python example below, `pdf_data` holds the base64 string of the file:

```python
{
    "type": "document",
    "source": {
        "type": "base64",
        "media_type": "application/pdf",
        "data": pdf_data,
    },
}
```